# Planning memo: consolidating our service tools behind Claude's tool search on Amazon Bedrock

**To:** platform engineers

Our assistant began with eight tools, and standard tool calling suited it, as it does any catalog of fewer than 10. We now have 45 GitHub, Slack and Jira tools. This memo recommends the tool search tool, which lets Claude search the catalog and load only the definitions a request needs.

**Why now.** Three adoption criteria apply. Our count has passed the threshold of 10 or more tools. The library expands with each integration. Our own tests show tool selection accuracy slipping as additions land. A fourth criterion, aggregating multiple MCP servers into 200+ tools, does not describe us today.

**The API change.** We call Claude on Bedrock's `bedrock-runtime` through Converse, which does not offer tool search. The client has to switch to InvokeModel before rollout.

**Other platforms.** If we host elsewhere later, tool search is also supported through the Messages API on the Claude API, Amazon Bedrock, Claude Platform on AWS, Microsoft Foundry, and both the Anthropic managed and Google managed forms of Claude Models on Google Cloud.

**Renaming.** Current names are inconsistent: `post_message`, `newPR`, `list_repos`. We will prefix each by service, giving `slack_post_message`, `github_new_pr` and `github_list_repos`. With a shared prefix like `github_` or `slack_`, one search can match all of a service's tools.

**Order of work.**
1. Move the client to InvokeModel.
2. Rename the tools.
3. Add the search tool, and mark the tools Claude should discover with `defer_loading: true`.